Agent connectors are the way Claude gets tool access in the claude-tag-oncall plugin, which adds oncall skills to @Claude in Slack. They are admin-configured credentials that Claude itself holds, and the plugin has Claude use them directly. When no agent connector reaches the data an investigation needs, the plugin directs Claude to ask the people in the thread for a paste, an export, or a link pinned to the time window. That request is made once per audience.